**`slack_channels.create`, `retrieve` and `update` (Claude Tag, Anthropic Python SDK, beta)**

`client.beta.organization.claude_tag.slack_channels` has three methods that return a single `BetaClaudeTagSlackChannel`. `create(**params)` sends POST /v1/organizations/claude_tag/slack_channels. `retrieve(id, **params)` sends GET /v1/organizations/claude_tag/slack_channels/{id}. `update(id, **params)` sends POST to that {id} path. The identifier argument of `retrieve` and `update` is named simply `id`.

```python
client.beta.organization.claude_tag.slack_channels.create(**params)
client.beta.organization.claude_tag.slack_channels.retrieve(id, **params)
client.beta.organization.claude_tag.slack_channels.update(id, **params)
```